Some plans include wording that the reviewer should rewrite directly, such as a failure notice reading "We tried 3 times. It is in Scheduled." On a page made with the html-plan skill from anthropics/claude-plugins-community, such long text can be made editable, and the reader's changes are returned in diff form. The opening tag names the text with a label and gives it an id:

```html
<doc-draft id="copy" label="The failure notice">
```

That element is `doc-draft`, one of the runtime's fallback blocks for content the main blocks do not suit.